A custom tool in Claude Managed Agents is a tool whose calls are answered by the developer's own app. Defining one takes three things: a name, a description and an input schema. The handler code that responds to a call belongs to the developer's app. Custom tools are meant only for that situation; a third-party service such as Slack is reached through an MCP server instead.